**Q: So if someone walks into screening with a condition they already have, we don't log that as an adverse event, do we? That's how I remember the anthropics/healthcare protocol template handling it.**

You remember it correctly, with one condition attached. The example text in section 8.3.4 of the template, part of the clinical-trial-protocol skill in Anthropic's anthropics/healthcare repository, treats any medical condition present when the participant is screened as baseline, and it is not reported as an adverse event. However, if the participant's condition deteriorates at any time during the study, it is recorded as an adverse event. This is example wording that protocol writers can customize for their trial.